**Q: If I tell Claude up front that we don't have Tamarac connected, it'll take my word for it and skip the check during a rebalance review, right?**

No. In Anthropic's Claude for Financial Advisors plugin, the portfolio-rebalance-review skill says an advisor's statement that a system isn't connected, or that none is, doesn't decide the matter. Its reason is that advisors often don't remember what they connected.

Claude is instructed to look for each system's tools first, in its tool list and through `ToolSearch` by the system's name where the session offers it, before naming any system as not connected. When it does report Envestnet/Tamarac or another platform as missing, the skill has it phrase that as what its own check found, not as a repeat of what you told it.